**One of our services takes a token in a header and an older one wants a login and password. Which Claude Tag credential types match those?**

Use `bearer` for the first and `basic` for the second. In the Claude Tag API, in beta for Claude Enterprise organizations, a `bearer` credential is for an API key or token in an HTTP header. It takes `headers`, a list of objects that each have a `name` and a `value`. A `basic` credential is for a username and password and takes `username` and `password`. These are the two `auth` objects, with shell variables standing in for the secrets:

```json
{"type": "bearer", "headers": [{"name": "Authorization", "value": "Bearer $BILLING_API_KEY"}]}
```

```json
{"type": "basic", "username": "$SERVICE_USERNAME", "password": "$SERVICE_PASSWORD"}
```